The Batch API is a poor fit when a user is waiting on the response, and tool search with `defer_loading` is overhead under roughly 10K schema tokens. A Claude API cost review that rules out options like these writes down why, and does the same for anything excluded because of platform availability. Later maintainers then have no need to argue the choices again. Reports from `/claude-api cost-optimize` hold these reasons under "Levers skipped".